The lead of a genealogy research app budgets a day to rework key handling in every service for API version `2026-10-21`. For the service that transcribes old parish records through Bedrock, a before-and-after comparison shows no difference in how the key is sent.

That result is expected. The upgrade moves API keys from `X-Api-Key` to `Authorization: Bearer <key>`, but several Anthropic SDK clients were sending a bearer token already:

- Python: `AnthropicBedrockMantle`
- TypeScript: `apiKey` in `@anthropic-ai/bedrock-sdk`
- C#: `ApiKey` in `MantleAwsClientOptions`
- Go: `APIKey` in `bedrock.MantleClientConfig`
- PHP: `Anthropic\Bedrock\MantleClient`
- Ruby: `Anthropic::BedrockMantleClient`
- Java: `apiKey` on the `AwsBackend`, `BedrockBackend` and `BedrockMantleBackend` builders

For these clients the key's header stays the same. The lead's time is better spent on services that use the standard client with `ANTHROPIC_API_KEY`, where the header does change.